**My habit from REST design is short nouns for everything, like `/weather`. Should the `name` field in a Claude API tool definition follow the same style?**

Drop that habit for tools and choose the specific name over the generic one: `get_current_weather` is better than `weather`. The bare noun gives a topic and nothing more, so it could mean a forecast, a historical record or today's conditions. The longer form states the action and exactly what comes back. Names such as `search_database` and `send_email` follow the same clear, descriptive pattern. The name is one of three required parts of a tool definition, alongside the description and the JSON Schema for inputs, so pair a specific name with a detailed description.